A tutoring app's agent keeps notes about each student's progress between lessons. Having moved the sandbox to their own cluster, the developers notice that a note written in the container doesn't show up outside it right away.

The notes live in a `memory_store` resource, and Claude Managed Agents delivers it differently by environment type. In a `cloud` environment, Anthropic mounts the store at `/mnt/memory/<name>/` as a live FUSE mount. In a `self_hosted` environment there is no live mount. The SDK's `EnvironmentWorker`, the helper that polls for work and executes tools, downloads each store to `/mnt/memory/<store-name>/` and syncs changes on an interval.

So the self-hosted directory is a working copy, and the app should expect edits to reach the hosted store at a sync. This requires the Python, TypeScript or Go worker, and is unavailable for self-hosted sessions on Claude Platform on AWS or Claude Models on Google Cloud (Anthropic managed).